No error signals one of the breaking changes between Claude Fable 5.1 and the models launched on November 9, 2026. Code that switched a conversation from `claude-fable-5-2` or `claude-mythos-5-2` to some other model lost content silently, because the API dropped what the other model could not read. The dropped content was the thinking blocks of Claude Fable 5.2 and Claude Mythos 5.2. A second restriction concerned accounts: an account could use those blocks only if it had produced them or was linked to the account that had.